For a forecast that needs receivables, payables, fixed costs and a cash balance drawn from reports and SuiteQL, the ledger involved is NetSuite. Where the inputs are aged receivables, bills, bank account balances and an organisation record giving currency and financial year, the ledger is Xero. This mapping of data to systems comes from the cash-flow-snapshot skill, which Anthropic ships in its small-business plugin in the anthropics/knowledge-work-plugins repository.